The widget-templates reference of the `build-mcp-app` skill, in the `mcp-server-dev` plugin, attaches a note to its confirm dialog template: for simple confirmation, prefer elicitation, which asks the user through a native form, over a widget. It points readers to `../build-mcp-server/references/elicitation.md` for that approach. The confirm dialog widget is meant for cases that need custom styling or context beyond what a native form offers.